**What comes back after I disable an API key?**

I figured it would be an empty success response, so I wasn't going to parse anything. Is there actually a body?

There is one. The Claude API's beta Disable API Key endpoint (`POST /v1/organizations/api_keys/{api_key_id}/disable`) returns a `BetaAPIKey` object that describes the key. It has eleven fields: `type`, `id`, `created_at`, `created_by`, `expires_at`, `key_type`, `name`, `partial_key_hint`, `principal`, `scope` and `status`. The `type` field names the kind of object and is always `"api_key"` for API keys. If your tool needs to log which key was turned off, `id` and `name` are right there in the response.